# Leaving behind a conversation that you can resume (async tools, Python)

With async tools on the Claude Messages API, an application answers a slow tool call with a `tool_result` whose `status` is `"running"` and delivers the outcome later. A loop can therefore exit while calls are unfinished. One cause is a failed request: the Anthropic Python SDK retries twice by default, so a short API overload ends the loop mid-run. `anthropic.Anthropic(max_retries=10)` makes that less likely, but the last retry can still fail, so the exit path needs care.

Anthropic's Python example handles every exit, normal or not, in `finally`:

```python
try:
    run_loop()
finally:
    unsent = take_finished(0)
    for tool_use_id in running:
        content = f"{packages[tool_use_id]}: This tool call was stopped before it finished. Its outcome is unknown."
        unsent.append({"type": "tool_result", "tool_use_id": tool_use_id, "content": content, "status": "failed"})
    running.clear()
    packages.clear()
    stop.set()
    executor.shutdown(wait=False, cancel_futures=True)
    if unsent:
        add_results(unsent)
    # save messages here
```

1. **Collect real outcomes first.** `take_finished(0)` returns final results for calls that are already done. A success has its output as `content` and no `status`. A call whose `future.exception()` is set gets `"status": "failed"` with text like `"{package}: {type(error).__name__}: {error}"`.
2. **Close the rest.** `running` maps `tool_use` ids to futures, and `packages` maps the same ids to what identifies the work, so each stopped call's failed result can name its package.
3. **Stop the work.** `stop` is a shared `threading.Event`. Setting it helps only if each slow tool watches it and stops, child processes included. Give each tool its own time limit too, so that every call ends.
4. **Save.** `add_results` puts the results into `messages`. No request goes out: they matter if the conversation is sent again later. Save `messages` at this point, even after a failure.